**Q: We turned on matter workspaces in the product-legal plugin. Where do marketing claims reviews get saved, and could one matter's files be read during another's review?**

With matter workspaces enabled, the marketing-claims-review skill in Anthropic's claude-for-legal repository loads the active matter's `matter.md` to pick up matter-specific context and overrides. It writes its outputs to that matter's own folder:

```
~/.claude/plugins/config/claude-for-legal/product-legal/matters/<matter-slug>/
```

On your second question, the skill instructs Claude never to read another matter's files unless the `Cross-matter context` setting is `on`. Unless that setting is `on`, a review of marketing copy for one matter is supposed to stay away from the files belonging to any other matter.